The breakdown-diagnosis skill in Anthropic's Claude for Manufacturing plugin prices a stoppage when someone asks what the downtime cost. It resolves the downtime cost per hour in a set order: `MFG_DOWNTIME_COST_PER_HOUR` if set, then a confirmed rate in the plant profile, then a placeholder there, labelled as such. Hours are multiplied by the rate, and the result is shown as an internal figure with its source. If neither route holds a rate, the skill reports minutes and hours, names the rate and both ways to set it, and stops. An industry figure is never used.